**claude-automation-recommender is read-only**

The `claude-automation-recommender` skill in Anthropic's claude-code-setup plugin is read-only. It analyzes the codebase and outputs recommendations for Claude Code automations, and its instructions say that it "does NOT create or modify any files." Putting a recommended hook, skill, subagent, plugin or MCP server in place is a separate step: users implement the recommendations themselves, or they ask Claude separately to help build them.